**My C# audit tool lists memory versions, but I want to display what each memory actually said at that point. Which call gives me the text?**

Fetch the version individually. In Claude Managed Agents memory stores (beta), a memory version is an immutable snapshot written whenever a memory changes. Retrieving one gives you every field that the list response has, plus the full `content` body, which the C# and Go SDKs name `Content`. The Python SDK form looks like this, where `version_id` comes from the version list and `store` is the memory store that owns it:

```python
version = client.beta.memory_stores.memory_versions.retrieve(
    version_id,
    memory_store_id=store.id,
)
print(version.content)
```

So the pattern is to list first, then retrieve each version whose text you want to show.